**Q: I came across something called Valuation Reviewer in the Claude marketplace. What is it for?**

Valuation Reviewer is a plugin listed in the Claude marketplace on claude.com. Its listing sums up the job in one line: "Ingests GP packages, runs valuation template, stages LP reporting." GP stands for general partner, the party that manages a fund, and LP stands for limited partner, an investor in that fund. The description covers three steps in order. The plugin takes in the packages that come from the GP, puts them through the valuation template, and then stages the reporting meant for the LPs. The marketplace page for Valuation Reviewer carries an "Add to Claude" link.